Purpose, owner, and version are the three details to write into an internal registry when a Skill for Claude goes live. The registry entry accompanies the upload that makes the Skill accessible across the workspace, and that upload goes through the Skills API. Together, uploading and registering make up the deploy stage in enterprise management of Agent Skills.